The issue detail panel in the Canopy build plan slides in from the right at a width of 680px, or appears as a modal overlay on smaller screens. Canopy is the JIRA-like app that the plan, kept in Anthropic's archived repository anthropics/riv2025-long-horizon-coding-agent-demo, specifies. The panel's main content includes an editable summary, a status dropdown, and a markdown editor for the description with a preview toggle and auto-save on blur. Its Activity section has All, Comments and History tabs and supports @ mentions with user autocomplete.